**Troubleshooting: "skill or command name refused" when Claude Code starts**

*Symptom.* Claude Code shows a startup notice like this one:

```text
1 skill or command name refused: run with --debug to see which ([names]), rename, then restart — a name may not hold hidden, direction-changing or blank-like characters, < or >, or be over 256 characters
```

*Cause.* At least one skill or custom command has a name that Claude Code won't accept. A name is refused when it contains hidden, direction-changing or blank-like characters, contains `<` or `>`, or runs past 256 characters. The item then either fails to load or loads without its `name` field.

*Telling the two outcomes apart.* The result depends on which name was refused.

| What was refused | Effect | Debug log line |
| :- | :- | :- |
| The name the item goes by: a skill's directory name, or a command file's name or subfolder | Not loaded. It is absent from the `/` menu and Claude can't invoke it. | `<name> is not offered` |
| A skill's frontmatter `name` | The skill loads, but the `/` menu doesn't show that value and typing it doesn't invoke the skill. | `<name value> is not shown for <skill>` |

*Finding the culprit.* The notice gives a count without naming the items. Launch from your shell with debugging on:

```bash
claude --debug
```

Search the debug log for `[names]`. Every name that the notice counted has one line there. Some hidden characters are written out as codes, so a zero-width space appears as `\u{200B}` and you can see its position in a name that looks normal on screen.